The booking system of a climbing gym is a .NET project, and its maintainer has sketched a hand-written HTTP wrapper so that Claude can draft class descriptions. A colleague asks whether a ready-made library exists.

The official Anthropic SDK for C# covers this, and setup takes three steps. First, add the package from the project folder:

```bash
dotnet add package Anthropic
```

Then import the `Anthropic` namespace, which contains `AnthropicClient`, and construct the client:

```csharp
using Anthropic;

AnthropicClient client = new();
```

Created with no options, the client resolves credentials from the environment: `ANTHROPIC_API_KEY`, `ANTHROPIC_AUTH_TOKEN`, or a profile from `ant auth login`. No key belongs in the code. For a trial outside the booking system, the sequence is `dotnet new console`, `dotnet add package Anthropic`, an edit to `Program.cs`, and `dotnet run`. Requests are then sent with `client.Messages.Create`.